Two inspectors at an agency using Claude for Government compared screens and noticed that Omar's Claude Desktop home screen looked older than his colleague's single message box. He wanted to know which release he had and how to catch up.

To find the version of Claude Desktop, Omar opens About from the app's menu and reads the number before the first dot. A 4 or higher means he has the newer home screen, with one message box and no choice between Chat and Cowork. A lower number means an earlier version. To get the newer home screen, he selects Check for Updates in the app's menu. If he can't do that on his computer, he asks his IT administrator to update the app.